**Capturing intent: the Plan stage of the AI-native SDLC**

The software development lifecycle (SDLC) is the process that takes software from idea to production. Anthropic's AI-native SDLC playbook, written by Louis Claxton and dated August 21, 2026, opens with Stage 1: Plan, whose play is called "Capture as intent.md." The file `intent.md` is a proto-spec in markdown, kept under version control. It records what is wanted, why, and under which constraints. Intent is captured once, in the words of the originator (the person who had the idea), and the next stage can consume the file immediately.

The playbook's case for this play rests on a criticism of traditional planning. In its account, an idea goes through backlog entries, user stories, story points and refinement meetings before anyone can act on it. Ownership changes at every handoff, so engineering receives something several steps removed from what the originator meant.

An `intent.md` can enter the process by different routes: a person has an idea, someone files a ticket, or an alert surfaces an incident. Whether the intent comes from an event trigger or an agent, the product owner reviews and corrects the agent-written file before it is committed.

The playbook lays out five steps for executing the play. The originator first describes the problem to Claude, with no formal language required. Next comes brainstorming, during which Claude asks what an analyst would ask about scope, users, constraints and what success looks like. The originator then has Claude write the result as `intent.md` using the organization's template and corrects whatever Claude misunderstood. Finally, the file is committed to a shared home for intent, where the product owner picks the idea up.